**Routing Claude's batch requests to the right function**

Defining a schema for a tool that bundles other tool calls is not enough on its own, since the application must also dispatch Claude's call to the code that handles it. An application that already routes `get_current_datetime`, `add_duration_to_datetime` and `set_reminder` needs one more case, sending `batch_tool` input to `run_batch`, the function that runs each listed invocation. The Claude Academy course "Claude with Google Cloud's Vertex AI" places this case at the end of the Python routing function `run_tool(tool_name, tool_input)`:

```python
    elif tool_name == "batch_tool":
        return run_batch(**tool_input)
```